The `id` field of `BetaDeletedOrganizationWebhookEndpoint`, the object that the Claude API's beta Delete Organization Webhook Endpoint method returns, is deprecated. It is a string containing the ID of the deleted webhook endpoint. Code should read `webhook_endpoint_id` instead. Switching fields does not change the result, because `id` always has the same value as `webhook_endpoint_id`.